# Design Note: Argument Shapes for a Wrapper Around the Anthropic Go SDK

We are adding a thin logging layer over several `anthropic-sdk-go` calls. One wrapper signature cannot cover them, because the methods we need come in four shapes. Every shape starts with a `context.Context` and returns a pointer together with an `error`.

**Context alone.** `client.Organization.Get(ctx)` has no ID and no params. It reads GET /v1/organizations/me and returns `*anthropic.OrganizationInfo`.

**Context and params.** Creating a user profile, which is a top-level resource, involves no parent ID. `client.UserProfiles.New` takes an `anthropic.UserProfileNewParams`, sends POST /v1/user_profiles and returns `*anthropic.UserProfile`.

**Context, parent ID and params.** Two of our calls create something beneath an existing resource, and the parent's ID comes second. A new skill version comes from `client.Skills.Versions.New`, which posts an `anthropic.SkillVersionNewParams` to /v1/skills/{skill_id}/versions and returns `*anthropic.SkillVersion`. An action URL for a user profile comes from `client.UserProfiles.ActionURLs.New`, which posts an `anthropic.UserProfileActionURLNewParams` to /v1/user_profiles/{user_profile_id}/action_urls and returns `*anthropic.UserProfileActionURL`. Since `ActionURLs` exposes nothing except `New`, our layer needs exactly one wrapper for that service.

**Context and ID.** `client.Organization.ExternalKeys.Validate` is a POST, yet it accepts no params value. The external key's ID fills /v1/organizations/external_keys/{external_key_id}/validate, and the call returns `*anthropic.OrganizationExternalKeyValidateResponse`.

```go
org, err := client.Organization.Get(ctx)
profile, err := client.UserProfiles.New(ctx, profileParams)
version, err := client.Skills.Versions.New(ctx, skillID, versionParams)
actionURL, err := client.UserProfiles.ActionURLs.New(ctx, userProfileID, urlParams)
result, err := client.Organization.ExternalKeys.Validate(ctx, externalKeyID)
```

Our decision is to write one wrapper per SDK method, each keeping that method's argument order and return type.